**Q: I'm new to agents. How can Claude analyze hundreds of records without all of them filling up its context window?**

By handling them in code. In the Claude API, Programmatic Tool Calling (PTC) lets Claude write code that calls tools and works on the results in the code execution environment. The Claude Cookbook expense example (November 24, 2025, `claude-sonnet-4-6`) showed this context preservation as PTC's primary benefit. Claude's code fetched hundreds of expense line items, parsed the JSON, filtered by status, summed amounts by category and compared the totals against budget limits. The raw expense data and its metadata were not sent through the model's context window, which produced a significant drop in token usage: 15,919 tokens against 110,473 with traditional tool calling.